A CREST, CHECK, or FedRAMP 3PAO accreditation is enough on its own to fill the evidence requirement for a penetration testing or cybersecurity firm, provided it's held in the firm's own name. The same goes for a recent CVE credit, a listing as a CVE Numbering Authority, or full membership in FIRST, the Forum of Incident Response and Security Teams. Just one is needed when such a firm applies to use Claude under Red Team Access in the Cyber Verification Program (CVP), though approval isn't automatic.